A developer on a research library's cataloging tool wants to hand Claude a short recipe for pulling text from papers, with a working snippet up front and rarer procedures kept elsewhere. He asks what format to write it in.

For Agent Skills on Claude Platform, the answer is Markdown. A Skill's main instructions form the body of its `SKILL.md` file, which can mix headings, inline code examples and links to bundled files:

````markdown
# PDF Processing

## Quick start

Use pdfplumber to extract text from PDFs:

```python
import pdfplumber

with pdfplumber.open("document.pdf") as pdf:
    text = pdf.pages[0].extract_text()
```

For advanced form filling, see [FORMS.md](FORMS.md).
````

The quick start gives a Python snippet using `pdfplumber` for text extraction. The last line defers form filling to `FORMS.md`, a bundled file that Claude reads with bash when a task calls for it.